**Setup of the Pinecone plugin for Claude Code isn't going well for me. Where do I look for troubleshooting?**

The plugin has its own help command. Run this slash command in Claude Code:

```
/pinecone:help
```

It provides setup guidance and troubleshooting for the Pinecone plugin, which integrates the Pinecone vector database with Claude Code. The help command sits alongside two others with different jobs: `/pinecone:quickstart` generates AGENTS.md files and walks through a Python tutorial, and `/pinecone:query` searches indexes interactively. For questions about getting the plugin set up or fixing a problem with it, `/pinecone:help` is the relevant one.